Forward-looking figures are preferred over historical ones when computing the multiples of comparable public companies, although both versions get calculated. The forward version uses the coming twelve months and is labeled Next Twelve Months, or NTM; the historical version uses the twelve months just past and is labeled Last Twelve Months, or LTM. That preference for NTM is set out in the trading comps guidance of `valuation-methodologies.md`, a file of the initiating-coverage skill in the equity-research plugin of Anthropic's anthropics/financial-services GitHub repository.